Tomás administers Slack and Claude for a publisher on Enterprise Grid. He opened the console page for a private editorial channel that two workspaces share, hoping to copy the value his gateway should accept, and the page said the channel has no subject yet.

This is expected behavior in Claude Tag. The subject is the `sub` claim of the identity token Claude presents through Federated agent access, and some channels don't get one until their first session. A private channel shared across workspaces in an Enterprise Grid is one such case.

Tomás mentions `@Claude` in the editorial channel and then reloads its page under **Claude's access > Channels**. He then copies **Subject for federated access** from the **Advanced** tab, under **Identifiers**. Copying it requires being an organization Owner or an admin with full Claude Tag management permission.